The Risk Assessment and Assumption Analysis skill, part of Anthropic's Bio-Research plugin, treats a two-axis evaluation as the most important concept in choosing a scientific problem. Likelihood of success runs along the X-axis, and impact if successful runs along the Y-axis. The skill concentrates on the first of these. Through systematic risk analysis it helps users move a project rightward, that is, toward a greater likelihood of success.